# Security note: limiting who can call Claude with an Idira SWA token

Idira Secure Workload Access (SWA) issues a workload a JWT-SVID, a short-lived JSON Web Token that Workload Identity Federation exchanges for an Anthropic access token. In the file-based setup, spiffe-helper fetches it from the SWA Agent, writes it to a file that the Anthropic SDK reads, and refreshes it before expiry. A token provider, which fetches the JWT-SVID in code, is the alternative to the file.

**The exposure.** Read access to the token file is enough to call the Claude API as the workload. Nothing except the workload should be able to read it.

**Storage on Kubernetes.** The spiffe-helper sidecar runs as the same user as the workload. A memory-backed `emptyDir` (`medium: Memory`), mounted at `/run/swa-agent/anthropic` in the sidecar and in the application container, keeps the token off disk.

**Storage on VMs and bare metal.** A system service runs spiffe-helper as the workload's user, with a tmpfs directory as `cert_dir`. Since tmpfs is cleared on reboot, the service creates the directory on start; under systemd, the settings are `RuntimeDirectory=swa-agent/anthropic` and `RuntimeDirectoryMode=0700`.

**Lifetime.** The trust domain's `jwt.token_ttl` must not exceed `3600` seconds, because Anthropic rejects longer-lasting JWT-SVIDs by default.

**Scope.** The Claude federation rule admits a single workload when its `match` block holds the complete SPIFFE ID and the Anthropic audience:

```json
"match": {
  "subject_prefix": "spiffe://prod.example.com/k8s-nodegroup/ns/my-namespace/sa/my-service-account",
  "audience": "https://api.anthropic.com"
}
```